**Q:** We rolled out prompt caching and web search in our Claude app last month, and I'd love to show the team what changed. Will the organization usage report reflect either one, or is it just tokens in and tokens out?

**A:** Both show up. The `/v1/organizations/usage_report/messages` endpoint measures four kinds of tokens: uncached input, cached input, cache creation and output. Comparing the three input-side figures before and after your rollout shows how caching is being used. The endpoint also tracks usage of server-side tools, and web search is one of them.

This endpoint belongs to the legacy Usage and Cost API for Claude Console organizations and takes an Admin API credential. For a new integration, use the Usage and Cost Analytics API (beta).